The `allowed_callers` setting decides who invokes Claude's web search tool in the Messages API: Claude directly, or code that Claude runs in code execution. The second route is dynamic filtering, where that code trims results before they reach the context window; it is available with Claude 4.6 and later models and Claude Mythos Preview. All tool versions accept the setting. Its default is `["code_execution_20260120"]` on `web_search_20260209` and later, instead of `["direct"]`. This definition overrides the default:

```json
{"type": "web_search_20260209", "name": "web_search", "allowed_callers": ["direct"]}
```